**An NDA we received lets the other side use whatever they remember. How does the NDA triage in Anthropic's commercial-legal plugin treat that?**

That is a residuals clause. The nda-review skill, part of the commercial-legal plugin in Anthropic's claude-for-legal GitHub repository, describes it as a clause letting the receiving party use information retained in unaided memory. The skill treats its acceptability as a playbook question, meaning it depends on the team's recorded positions. The conditions matter as well: narrow "unaided memory" wording differs from a broader scope that covers notes or copies. Claude is told to apply the position in `~/.claude/plugins/config/claude-for-legal/commercial-legal/CLAUDE.md`, and if that playbook doesn't address residuals, to ask the user.